**Fixing timid palettes and flat backgrounds**

Timid, evenly distributed palettes and plain solid-color backgrounds can be countered in the system prompt when Claude Opus 4.5 or Claude Opus 4.6 builds a frontend. For color, ask for one cohesive aesthetic, CSS variables to keep it consistent, dominant colors with sharp accents, and inspiration from IDE themes and cultural aesthetics. For backgrounds, this wording is available:

```text
- Backgrounds: Create atmosphere and depth rather than defaulting to solid colors. Layer
CSS gradients, use geometric patterns, or add contextual effects that match the overall
aesthetic.
```

Both directions belong to Anthropic's sample `<frontend_aesthetics>` system prompt snippet.